Before a Claude Enterprise organization can manage its Claude Tag Slack settings from its own systems, it needs a credential, and its Primary Owner is the person who makes one. The Primary Owner goes to claude.ai and creates an Admin API key carrying the `read:claude_tag` or `write:claude_tag` scope. That key is what the organization uses with the beta Claude Tag API.